Reading, changing and removing one channel in the Zoom Video Management API all happen at the same path, according to the Video Management reference in the partner-built Zoom plugin for Claude. Getting details is a GET named `getChannelDetail`, updating is a PATCH named `UpdateVideoChannel`, and deleting is a DELETE named `DeleteChannel`; the path is `/video_management/channels/{channelId}`. A fourth operation, summarized as "Channel actions", is also a PATCH but goes to `/video_management/channels/{channelId}/actions`, and its operation ID is `channelActions`.